Fourteen nightly conversations about seed orders were retrievable on Tuesday, and by Wednesday a garden supply wholesaler's reporting tool couldn't find any of them. The buyer who owned the recurring job had tidied up her list of jobs that morning.

That cleanup explains the gap. The job was a Cowork scheduled task, and the tool reads its cloud runs from the Compliance API's remote session endpoints, which are open only to Claude Enterprise organizations. When a user deletes a scheduled task, the sessions that its runs started are deleted too. The remote endpoints stop returning a session once it is deleted, and the Compliance API has no means of recovering the transcript.

Users can delete a task whenever they choose. The wholesaler's developer should therefore copy needed transcripts out on a regular schedule, using a Compliance Access Key with the `read:compliance_user_data` scope.